**A turn span with timing and tokens but no messages**

A Claude Managed Agents turn span that shows identifiers, timing and token counts without any conversation text points to Metadata only, the default OpenTelemetry content mode. The turn's input belongs in `gen_ai.input.messages`, its output in `gen_ai.output.messages`, and the system prompt in `gen_ai.system_instructions` on the first turn span of a thread. A HIPAA or FERPA data-handling restriction with Anthropic also keeps destinations to metadata, whatever their setting. Otherwise, the mode that makes these attributes readable is Full content.